**Q: How does the analyzer in skill-creator explain what the winning skill did well? I'd like more than "it was better."**

The Post-hoc Analyzer is told to be specific and to quote from the skills and transcripts where relevant. This agent is part of Anthropic's skill-creator plugin (`anthropics/claude-plugins-official`) and runs after a blind comparison has picked a winner between two skills' outputs.

In step 5, where it identifies winner strengths, it considers four possible causes: clearer instructions that led to better behavior, better scripts or tools that produced better output, more comprehensive examples that guided edge cases, and better error handling guidance. One sample strength in its output template reads "Included validation script that caught formatting errors".